**When a message went somewhere you didn't intend**

Suppose a follow-up started a brand-new thread when you wanted it handled by the one already on the job, or a question turned into a thread when a direct reply would have done. The fix is to tell Claude: have it send follow-ups to the existing thread, or respond in the conversation itself. This is how you adjust message routing in Claude Code Projects, where threads are parallel sessions for tasks. The feature is a public beta for Pro, Max, Ultra, Team, and Enterprise plans.